New releases of the Claude Agent SDK for Python reach PyPI through GitHub Actions. A release begins when a maintainer opens the Actions tab of the anthropics/claude-agent-sdk-python repository and starts the publishing workflow by hand. The file that defines this manually triggered workflow is `.github/workflows/publish.yml`.